Trying out a Claude Managed Agents setup without writing SDK code takes a session, a prompt and a way to read the events back. Given `$AGENT_ID` and `$ENV_ID`, the `ant` CLI supplies the session with `SID=$(ant beta:sessions create --agent "$AGENT_ID" --environment-id "$ENV_ID" --title "Task" --transform id -r)`. The prompt goes in with `ant beta:sessions:events send --session-id "$SID" --event '{type: user.message, content: [{type: text, text: "Summarize X"}]}'`. Reading uses `ant beta:sessions:events list --session-id "$SID" --transform 'content.0.text' -r --format json`. Live viewing needs `ant beta:sessions:events stream` open ahead of sending.